The team behind a recipe site passes Claude links to dish photos on the Claude API and gets captions back. They are now moving the service to Amazon Bedrock and assume the links can stay as they are.

They cannot. Claude's vision feature has three image source types: `base64` (the encoded image inside the request), `url` (a link to an online image) and `file` (a `file_id` from the Files API). Amazon Bedrock, including bedrock-runtime, offers only the first. Claude Models on Google Cloud (Google managed) has the same restriction, so neither links nor file IDs work there.

The recipe service has to base64-encode each photo and embed it. In Python the content block has this shape, with `image1_data` holding the encoded string:

```python
{
    "type": "image",
    "source": {
        "type": "base64",
        "media_type": "image/png",
        "data": image1_data,
    },
}
```